**Q: Would a blocklist of bad case IDs do? A script turns our product docs into eval questions for a Claude API assistant, and reviewers keep catching ones with a cut-off expected answer.**

A blocklist removes only the cases that reviewers happened to see. When a pipeline produces the cases, a defect in one of them is a symptom of a fault upstream, and that fault has likely produced siblings that nobody has opened yet. Dropping or hand-patching individual items leaves those siblings in the set with the same bug. The rule is "fix the generator, not the filter": find the step in your script that cuts off the answers, adjust it, and regenerate the cases.